The compiler rejects an import in a furniture-stock checker written in TypeScript. Its developer is wrapping each browser action with her own code and tried to pull all three parameter types from one module.

They live in two places. For an `execute` override on a driver built with the Anthropic TypeScript SDK's browser toolset (beta), the imports are:

```typescript
import type { BetaToolsetCallContext } from "@anthropic-ai/sdk/helpers/beta/toolsets";
import type {
  BetaBrowserMemberInput,
  BetaBrowserMemberName
} from "@anthropic-ai/sdk/resources/beta";
```

`BetaToolsetCallContext` types the first argument, `ctx`, and is the one that comes from the `helpers/beta/toolsets` path. `BetaBrowserMemberName` types `name`, which identifies the member (browser action) being called. `BetaBrowserMemberInput` types `input`. Those two come from `resources/beta`. Once the override compiles, the SDK counts every member as implemented, so she should use `configs` to disable those her driver can't serve.